A WebSocket MCP server is a Model Context Protocol server that a Claude Code plugin reaches over WebSocket for real-time bidirectional communication. The plugin-dev server types reference calls it best for streaming and low-latency applications. Its entry uses `"type": "ws"` and a `wss://` URL, with authentication in `headers`. The URL below is an example:

```json
{
  "realtime": {
    "type": "ws",
    "url": "wss://mcp.example.com/ws",
    "headers": {
      "Authorization": "Bearer ${TOKEN}",
      "X-Client-ID": "${CLIENT_ID}"
    }
  }
}
```